A missing connector does not stop an owner from choosing Notion or Canva delivery in Anthropic's Small Business plugin. The choice is still saved. Until the connection exists, deliverables arrive as visual artifacts, the plugin's default styled pages, and Claude is instructed to tell the owner so and to offer help with connecting the tool. This fallback is defined in the brand-style skill.